spiffe-helper, the process that writes a JWT-SVID identity token to a file for the Anthropic SDK, is what Idira Secure Workload Access (SWA) identifies in the file-based setup for the Claude API. The SPIFFE ID in the Claude federation rule must therefore be filled in with the values for where spiffe-helper runs. In Kubernetes, those values are the pod's namespace and its Kubernetes service account.